One string, one parallel agent: that is how work is described for fan-out in Anthropic's Python orchestration mode example for the Claude API, which uses `claude-opus-5-6`. A tool input such as the following would run two agents and gather their results once they finish:

```json
{"subtasks": ["Check how the parser handles empty input", "Review the retry logic"]}
```

The prompts have to be independent of each other. The input is an object with one required property, an array whose items are strings. That array is `subtasks`, and the custom tool that accepts it is `Workflow`.